**Q: I run on-call for our team. When an alert fires, people waste time finding the right repo and typing the same investigation prompt into Claude Code. Can one click do both?**

Claude Code deep links are built for this. A deep link is a `claude-cli://` URL that opens Claude Code in a chosen repository with a chosen prompt already in the input box, and the engineer presses Enter to send it. Typical places to put one:

- An incident runbook step that opens the affected service's repo with a diagnostic prompt
- A monitoring alert or dashboard that links to an investigation prompt for a specific metric
- A CI failure notification that pre-fills the name of the failing job

Check one condition first: the platform showing the link has to allow custom URL schemes. GitHub-rendered Markdown doesn't allow `claude-cli://`, so there only the label appears.